**Q: Procurement system connected. What does `/vendor-review` in Anthropic's Operations plugin pull from it?**

With a procurement connector connected, the `/vendor-review` skill pulls current contract terms, spend history and renewal dates. It also compares pricing against existing vendor agreements. The skill, part of the Operations plugin in Anthropic's GitHub repository anthropics/knowledge-work-plugins, marks this connector type with the placeholder `~~procurement`.

Both behaviors are conditional on that connection. The plugin's commands work standalone as well, so without a procurement connector the user supplies details such as contract terms, pricing, a proposal document or current performance data directly when running the review.